The thinking configuration of a Claude request consists of the mode and, in extended mode, `budget_tokens`. It is rendered into the prompt, so under prompt caching a change to it always invalidates cached message blocks. The effect on the tools and system caches is model-specific: they are also invalidated on models that render the configuration ahead of them.